**Q: We got approved via our vendor's link. What's my part in actually turning EFS on?**

For Enterprise Frontier Safeguards (EFS, in beta), start by reading what getting access changes. Then work in Anthropic's Verification Portal at https://portal.anthropic.com:

1. Open **Enterprise Frontier Safeguards** under **Programs**.
2. Click the setup button that it shows, such as **Finish setup**.
3. Answer whether each organization is for internal use or customer use, following the setup guide's definitions.
4. Confirm the program requirements and accept the terms.

Selecting **Customer use** and accepting the terms are choices that you can't undo yourself. After these steps, ask the vendor how to set up your bucket and key. Your requests through the vendor get EFS only if the vendor supports it.